**Runbook: turning on customer attribution for Bedrock and Vertex AI traffic**

This runbook is for a gateway that resells Claude through Amazon Bedrock and Vertex AI and wants each request tied to an end customer. The tie is a user profile ID, a `uprof_` value issued when the customer is registered.

**Step 1. Pick the organization that will hold the profiles.** For these two platforms it can be a Claude API organization or an organization on Claude Platform on AWS.

**Step 2. Link the cloud accounts.** Connect the AWS account (for Bedrock) and the Google Cloud project (for Vertex AI) to the organization from step 1. Finish this before any request carries an ID.

**Step 3. Register each customer once.** With a Python SDK client for that organization:

```python
profile = client.user_profiles.create(
    name="Example Corp",
    access_type="passthrough",
    external_user_details={"reference_id": "cust-123"},
)
```

`name` holds the customer company's name. `"passthrough"` marks a customer that buys API access from you, while a customer that uses your product keeps the default, `application`. The `external_user_details` dictionary carries a `reference_id`. Store `profile.id` on the customer record, because the call isn't idempotent.

**Step 4. Send the ID on every request.** Vertex AI takes it in the `anthropic-user-profile-id` header. Bedrock takes it as a top-level `user_profile_id` body field, and only on the models and endpoints that accept it. Elsewhere on Bedrock the field can return a 400.

**Step 5. Don't treat success as verification.** On both Bedrock and Vertex AI, a request can succeed without confirming that its ID matches an existing profile. A test that only checks for a successful response therefore says nothing about whether the ID is right. Confirm instead that the value sent is the `id` stored in step 3.